**In code, how do I branch on whether a web fetch worked? My try/except around the Claude API call never fires.**

A failed fetch still comes back as HTTP 200, so the status tells you nothing about it. Claude receives the error result and carries on with the turn. Look inside each `web_fetch_tool_result` block in the response and read `content.type`. A value of `web_fetch_result` means success. A value of `web_fetch_tool_result_error` means failure, and an `error_code` field sits beside it:

```json
{
  "type": "web_fetch_tool_result",
  "tool_use_id": "srvtoolu_a93jad",
  "content": {
    "type": "web_fetch_tool_result_error",
    "error_code": "url_not_accessible"
  }
}
```

Branch on that inner `type`, and use `error_code` to find out why the fetch failed.